Batched long outputs, a managed agent harness and executor-advisor model pairing each arrived on the Claude API in spring 2026 with a beta header of its own. For outputs up to a 300k `max_tokens` cap on the Message Batches API with Claude Opus 4.6 or Claude Sonnet 4.6 (March 30, 2026), the value was `output-300k-2026-03-24`. For autonomous agents on Claude Managed Agents (April 8, 2026), it was `managed-agents-2026-04-01`. For mid-generation guidance from a higher-intelligence model through the advisor tool (April 9, 2026), developers included `advisor-tool-2026-03-01`.